**Who starts a Claude Code channel server?**

Developers building a webhook channel for Claude Code don't need a separate terminal running their server. Claude Code launches it as a child process when it starts, and the HTTP listener binds to whatever port the server configures. A channel is an MCP server that feeds external events to Claude, and the feature is a research preview. What makes the launch happen is a normal MCP config entry, for example in the project's `.mcp.json`:

```json
{ "mcpServers": { "webhook": { "command": "bun", "args": ["./webhook.ts"] } } }
```

A relative path works there; user-level config in `~/.claude.json` needs the full absolute path.